On a site reliability team, Adaeze upgraded a C# service to Anthropic.GoogleCloud 0.2.0 because she heard that it could report its own activity to the team's tracing dashboard. After the deployment, the dashboard shows her web and database operations, yet nothing from the Anthropic client appears.

She is missing one registration step. Anthropic.GoogleCloud is the Google Cloud package of the Anthropic C# SDK, and version 0.2.0, released on 2026-10-14, added native OpenTelemetry tracing to the client. To get the SDK's spans (the records of individual operations in a trace), an application had to add this source to its tracer provider, the component that collects spans:

```
com.anthropic.sdk.csharp*
```

The trailing asterisk is part of the value. Adaeze adds it, and she also confirms that nobody disabled tracing with `OpenTelemetry = false` on the client or with `ANTHROPIC_OPEN_TELEMETRY=false`.